**Claude said "the tests are running" and ended its turn. Is my loop supposed to exit now?**

*I'm new to async tools on the Messages API and expected Claude to always call the wait tool after starting something slow.*

Keep the loop alive. Anthropic's async tool loop tutorial, which uses `claude-opus-5-6`, describes two ways Claude waits after calling a slow tool such as `run_tests`: it calls the `wait` tool, or it ends its turn. It might first say that the work is running.

Your loop has to handle both. For a response containing only a `wait` call while work is running, the tutorial's loop holds off answering until a call finishes or the time limit passes. For an ended turn with a call still running, it waits up to 30 minutes for a call to finish, then sends the late result, the final output delivered in a later message.